**Q: Am I right that if I hook Anthropic's Data Analyst plugin up to our Snowflake warehouse, Claude can run the queries itself and I stop pasting results back and forth?**

Yes. The README of the Data Analyst plugin (anthropics/knowledge-work-plugins) recommends connecting a data warehouse MCP server for the best experience. The MCP server is the connection that gives Claude direct access to your data. Snowflake is one of the examples named, alongside Databricks, BigQuery and any SQL-compatible database.

With that connection in place, the README says Claude will do four things: query your data warehouse directly, explore schemas and table metadata, run analyses end-to-end without copy-pasting, and iterate on queries based on the results it gets.